**Why Claude Desktop may ignore SSH and local-session keys in a managed settings file**

A computer can carry both a managed settings file and an MDM policy for Claude Code. Once that policy sets any policy key, Claude Desktop by default disregards the file's values for `sshHostAllowlist`, `disableDesktopLocalSessions` and `disableSshSavedPasswords`, so these keys go in the policy. The policy has to be Claude Code's, because Desktop's own device management policy is the wrong place for them. On Windows it lives at `HKLM\SOFTWARE\Policies\ClaudeCode`, and on macOS it uses the `com.anthropic.claudecode` domain.